**macOS configuration locations for Claude Desktop on 3P**

Claude Desktop on third-party (3P) reads two managed locations, set through mobile device management (MDM), and one local location on macOS:

```
Managed (machine): /Library/Managed Preferences/com.anthropic.claudefordesktop.plist
Managed (user):    /Library/Managed Preferences/<user>/com.anthropic.claudefordesktop.plist
Local (user):      ~/Library/Application Support/Claude-3p/configLibrary/
```

The two managed paths use the same plist name, and the user path adds a `<user>` folder. The local path is a directory rather than a single file. If a Mac has two managed profiles, put every key in the machine profile.